**Question:** I pay for Claude and a coworker mentioned it can "work inside your browser." What is that, and would I need to give it separate accounts for the sites I use?

**Answer:** Your coworker means Claude in Chrome, an extension for the Chrome web browser that is available to users on paid Claude plans. It puts Claude inside your browser, where it can see pages and click what needs clicking. Separate accounts aren't needed. Claude operates with your permissions, your logins and your context, and takes action on the sites you already use every day. Two conditions decide whether you can use it: you need a paid plan, and the browser has to be Chrome.